The quick draft defined by Anthropic's `k12-lesson-plan-creation` skill is an in-chat preview with six parts. One line names the grade, topic and anchor standard (code plus a gist of ten words or fewer). A summary follows, at most 3 sentences long. The sequence gets one bullet per phase, giving name, minutes and one line of what happens. Then come the actual student tasks at a glance, the assumed prerequisite skills or key vocabulary so the teacher can catch a mismatch with the class, and the exit ticket. Phases, tasks, tiers and sections use the names the plan will use.